**I found the Computer Use Demo in Anthropic's quickstarts on GitHub and want to pitch in. Is there a document that explains how, and are there any rules about behavior?**

Read `computer-use-demo/CONTRIBUTING.md` in the GitHub repository anthropics/claude-quickstarts. That file outlines the process and guidelines for contributing to the Computer Use Demo quickstart, including the contribution policy, development setup, coding standards, testing, commits and pull requests. It also has a short code of conduct, which reads: "Please be respectful and constructive in all interactions." The stated aim of the project is to maintain a welcoming and inclusive environment for all contributors.